An operations engineer has just put a company's Zoom meeting page behind a CDN, and the console now shows "SharedArrayBuffer is not defined". According to the Zoom plugin's SharedArrayBuffer guide for the Meeting SDK Web, this error means that the headers aren't configured or that the browser doesn't support cross-origin isolation, which the shared-memory API SharedArrayBuffer requires. The headers in the guide's recommended method are:

```
Cross-Origin-Opener-Policy: same-origin
Cross-Origin-Embedder-Policy: require-corp
```

Its fix has three steps. First, she opens the Network tab in DevTools and verifies that the headers are being sent. Second, she ensures that they are on ALL responses, not just the HTML. Third, she checks for conflicting headers coming from the CDN or a proxy.